Which language a Claude agent is written in decides whether it can read events incrementally while the SDK drives the tool loop. A PHP project gets the automated loop but currently cannot stream from it. A Rust project gets neither from a runner, because that SDK ships none, and it relies on the manual loop. Teams working in Ruby, Java, Go, C#, TypeScript or Python can have both at once. The feature they enable is streaming on the tool runner, which is in beta on every model.